Mei's script for a school budgeting office reads `message.content[0]` from a Claude API reply and expects to find the calculation that Claude wants run. It finds a paragraph of prose instead.

A response's `content` is a list of blocks, and the tool call is not necessarily the first one. In the recorded output of the Claude Cookbook calculator tool recipe (April 3, 2024, Anthropic Python SDK, code set to `claude-opus-4-1`), a response with stop reason `tool_use` held two blocks. A `text` block came first, and the `tool_use` block, which is Claude's request to run the calculator, came second. The recipe selects the call by its type and ignores its position:

```python
if message.stop_reason == "tool_use":
    tool_use = next(block for block in message.content if block.type == "tool_use")
    tool_name = tool_use.name
    tool_input = tool_use.input
```

Mei replaces her index lookup with this `block.type == "tool_use"` filter.